Months ago, one editor labelled every example in the test set for a news-headline sorter on the Claude API, marking each headline as politics, business or culture. The developer suspects that some calls were debatable, but she has stared at them too long to notice which.

A worthwhile periodic check for an eval like this is to bring in a strong model as a reader. She gives it three things: the cases, the rubric (the written grading criteria) and a few graded transcripts. Then she asks where a reasonable person would disagree with the label.

Anthropic's eval health checklist recommends this practice regardless of what an audit finds. For case sets too large to read inline, the checklist works in three tiers. Tier 1 runs programmatic checks over the full set, tier 2 closely reads a stratified sample, and the tier-3 auditor is the scaled-up version of this model review.